A memory's `path` in a Claude API memory store (beta) has character rules in addition to its length and segment limits. The string must be in Unicode Normalization Form C. It can't contain control characters or format characters, and it can't contain U+2028 or U+2029, the line and paragraph separators. These rules apply to the `path` sent in the body of a Create a Memory request.